**I assumed Zoom's Team Chat API could only post new messages. Is that all it does?**

It does more than post. The Team Chat API is Zoom's user-level integration, where messages appear as sent by the authenticated user. The Team Chat skill in the partner-built Zoom plugin, found in Anthropic's knowledge-work-plugins repository, lists five key features for it:

- Sending messages, either to channels or as direct messages.
- Listing a user's channels along with their metadata.
- Creating channels programmatically, public or private.
- Replying to a specific message in a thread.
- Editing or deleting messages.

A script could therefore create a private channel, post an update there, and later modify or remove that update. For messages with buttons or forms, the skill points to the separate Chatbot API.